**Reporting cost for selected child organizations**

A parent organization that wants spend for only some of its children uses a parent-level API key with `GET /v1/organizations/analytics/cost`, the Claude API's beta cost endpoint. Two kinds of entry behave differently. A child with HIPAA readiness enabled is excluded from the report, so listing it causes a 400 error, while an ID from outside the parent's children simply finds no match. The filter that takes these IDs, as `org_` IDs or organization UUIDs, is `organization_ids[]`, and the matching dimension is `organization_id`.

```http
GET /v1/organizations/analytics/cost?starting_at=2026-09-01T00:00:00Z&group_by[]=organization_id&organization_ids[]=<organization-uuid>
anthropic-beta: analytics-usage-cost-2026-08-24
```